**A renovation assistant working without its floor plan**

Sofia's kitchen-remodeling assistant runs as a Claude Managed Agents session. On Monday a customer shared the floor plan as a linked PDF. By Wednesday the session is still running, but the agent no longer has the plan.

In between, an admin switched off **Allow images and PDFs by URL** on the Claude Console's **Capabilities** page. A Managed Agents session then carries on without every image or PDF that has a `url` source, even those sent before the change. Switching the setting back on does not restore a dropped file to the agent.

Sofia has to send the plan again in a new message. Base64 and `file_id` (Files API) sources work with the setting off; a link needs it on, and a change can take up to an hour. The setting exists only on the Claude API, Claude Platform on AWS, and Claude Models on Google Cloud (Anthropic managed).